# Questions about reaching a self-hosted Claude Managed Agents Compose server

These answers apply to the Docker Compose development stack, which runs self-hosted Claude Managed Agents on one machine.

**At what address does the server answer?**
By default, port 8400 is published only on the Docker host's loopback address, so the URL is `http://127.0.0.1:8400`. The scheme is `http` because the stack serves plain HTTP.

**Does loopback publishing keep every other machine out?**
Not on every Docker version. Some Docker Engine releases before 28.3.3 let machines on the same local network as the host reach port 8400. The stack calls for the latest Docker Engine.

**How do I chat with a session?**
In an interactive terminal, run `ant beta:sessions connect` from the `ant` CLI, with `ANTHROPIC_BASE_URL` and `ANTHROPIC_API_KEY` pointing at your server.

**What if my environment has no interactive terminal?**
Split the exchange into two commands. `ant beta:sessions:events send` delivers your message, and `ant beta:sessions:events list` lets you read the reply.

**Can I see the session in a console?**
Yes, you can open a session in the console on your server. Trying it involves a second Compose file, selected with this setting:

```bash
COMPOSE_FILE=docker-compose.yml:docker-compose.oidc.yml
```

**Do I repeat that setting?**
You do if your shell doesn't retain variables from one command to the next. Once you reach the console step, write it ahead of each `docker compose` command, for example:

```bash
COMPOSE_FILE=docker-compose.yml:docker-compose.oidc.yml docker compose logs -f cma-server
```